Legislative researchers keep pasting text from news sites into Claude Desktop because Claude isn't looking anything up for them. They ask their administrator whether something is misconfigured.

Nothing is broken: **Web search** in Claude for Government is off by default. An administrator enables it on the **Config** page, which sets product behavior for members and sits under **Settings** in the web portal. Under **Integrations**, the administrator turns **Web search** on, saves, and then acknowledges how search works.

The researchers should expect a prompt each time. The **Require approval for each search** setting stays on, so members approve every search. No push is needed afterward, because Claude Desktop checks for changes at launch and while it runs.